Before approving a new add-on for her team, an IT administrator at a property management company wants a plain inventory of what gets installed. A colleague has asked for PDF checking tools inside Claude, and she needs to know what the pieces are and what each one does.

The listing for the Omitly plugin in the Claude marketplace shows four items under "What's included":

- Omitly, the component that runs on the user's computer.
- omitly-pre-send, described as the last step before a PDF leaves the firm.
- omitly-redaction, which checks a local PDF for sensitive content that is still exposed or recoverable and re-checks PDFs that were already "redacted".
- /check, a command that checks a local PDF on-device before it leaves the machine.

The listing, at claude.com/marketplace/plugins/omitly, also describes the tools as free and states that PDFs never leave the user's machine, which she can note in her review.